# Design note: Claude Code, Mantle and a central LLM gateway

**Context.** An organization sends all model traffic through one LLM gateway, which injects AWS credentials on the server side. Its developers use Claude Code with Mantle, the Amazon Bedrock endpoint that follows the native Anthropic API shape.

**Addressing.** Left alone, Claude Code derives the Mantle URL from the AWS region, which it resolves by the same precedence as for Amazon Bedrock. The design needs requests to reach the gateway, so it overrides the derived URL with `ANTHROPIC_BEDROCK_MANTLE_BASE_URL`, the variable meant for custom endpoints and gateways.

**Authentication.** Because the gateway supplies the AWS credentials, client-side authentication is disabled. Setting `CLAUDE_CODE_SKIP_MANTLE_AUTH=1` makes Claude Code send its requests without SigV4 signatures or `x-api-key` headers. The PowerShell configuration for each developer is:

```powershell
$env:CLAUDE_CODE_USE_MANTLE = "1"
$env:CLAUDE_CODE_SKIP_MANTLE_AUTH = "1"
$env:ANTHROPIC_BEDROCK_MANTLE_BASE_URL = "https://your-gateway.example.com"
```

Developers on Bash or Zsh set the same three variables with `export`.

**Verifying auto mode.** On Amazon Bedrock, a Claude Code session in auto mode asks Amazon Bedrock to check Claude's actions ahead of execution, and this is the default. How to confirm that the checks run for the main conversation depends on the connection. On a direct connection with Claude Code v2.1.319 or later, a developer sends a prompt in auto mode on a supported model, waits for the reply, runs `/status` and looks for `Enabled` in the **Auto mode server** row. That test is for direct connections. Sessions in this design pass through the gateway, so the team uses the procedure for debugging auto mode checks through a gateway or proxy.